Priyanka, an operations analyst, has installed the Zoom plugin from `anthropics/knowledge-work-plugins` and wants Claude to use its bundled MCP servers. She isn't sure what credentials to supply first.

Before using those servers, she exports bearer tokens for the Zoom surfaces she wants Claude to use. The plugin's README lists three environment variables:

```bash
export ZOOM_MCP_ACCESS_TOKEN="your_zoom_user_oauth_access_token"
export ZOOM_DOCS_MCP_ACCESS_TOKEN="your_zoom_docs_mcp_access_token"
export ZOOM_WHITEBOARD_MCP_ACCESS_TOKEN="your_zoom_user_oauth_access_token"
```

Two kinds of token are involved. `ZOOM_MCP_ACCESS_TOKEN` and `ZOOM_WHITEBOARD_MCP_ACCESS_TOKEN` each take a Zoom user OAuth access token. `ZOOM_DOCS_MCP_ACCESS_TOKEN` is different: it takes a Zoom Docs MCP access token. Priyanka replaces each placeholder string with her real token.